Neither the environment key nor a work item's `secret` is enough to edit that work item's metadata in a self-hosted environment, because both are rejected for this operation. A Claude API key is what gets accepted, except on Claude Platform on AWS and Claude Models on Google Cloud (Anthropic managed), where the platform's own credentials apply. These authentication rules belong to the beta Update Work Item endpoint, `POST /v1/environments/{environment_id}/work/{work_id}`.